**What an MCP client saves before opening the browser**

To check an authorization response when it comes back, a client needs a trustworthy expected value stored in advance. For that reason, MCP authorization (specification version 2026-07-28, which covers HTTP-based transports) requires one step ahead of the redirect to the user-agent. The client MUST read the chosen authorization server's validated metadata, and it MUST tie one field from that document to the per-request record containing the PKCE code verifier and any `state`. That field is `issuer`. If it came from somewhere that was never validated, comparing it with the returned `iss` parameter protects nothing.